**Q: A colleague told me the Roboflow plugin for Claude only runs inference on models you've already trained. Is that all it does?**

No, inference is just one of the capabilities that Roboflow's listing in the Claude marketplace describes. The listing says that connecting an AI agent to Roboflow turns it into a "computer vision expert." Once the connection is made, the agent gains Roboflow tools and skills. With those, the listing says, the agent can manage datasets, train models, run inference and build workflows, and it can help build a computer vision pipeline "with less friction." Model training and dataset management are therefore part of what the listing claims for the plugin, alongside inference.